Employees who need to find answers, or to finish tasks that take several steps across connected apps, are the users that Anthropic describes for one productivity listing on Claude Marketplace. The product links a company's knowledge and workflows across its systems. It was part of the additions announced on November 4, 2026, and it is called Glean.